Enterprise Frontier Safeguards (EFS) answers a question that can hold up adoption of Claude's most capable models in your product: a customer's security team wanting to know where safety data is stored and who reviews it. With EFS, your eligible customers use supported models while their safety data stays in a bucket that you or they hold. You need Anthropic's approval to offer it. The offering is in beta and is available under your agreement with Anthropic, such as the Commercial Terms of Service and the Service Specific Terms.